A news aggregator in Java has Claude extract article metadata. The developer needs at least one author per article and a date-formatted publication field, and so far both rules exist only as sentences in the prompt.

They can be written into the schema instead. With structured outputs, the Claude Java SDK derives a JSON schema from a class, and it reads Swagger Core (OpenAPI 3) annotations for type-specific constraints. `@ArraySchema` and `@Schema` both come from `io.swagger.v3.oas.annotations.media`.

```java
import io.swagger.v3.oas.annotations.media.ArraySchema;
import io.swagger.v3.oas.annotations.media.Schema;

static class Article {
    @ArraySchema(minItems = 1)
    public List<String> authors;

    public String title;

    @Schema(format = "date")
    public String publicationDate;

    public int pageCount;
}
```

`minItems = 1` constrains the list, and `format = "date"` constrains the string. The Java SDK doesn't transform schemas, so an unsupported constraint keyword is rejected by its local validation.